# Choosing where to work with Claude Tag: DM, public channel or private channel

Claude Tag, which is Claude added to a team's Slack workspace as a member, can be used in three kinds of places.

| Place | Who it is for |
|---|---|
| DM (direct message) | You and Claude |
| Public channel | Anyone on the team |
| Private channel | A specific group |

You get the same Claude in all three, so the choice is about the setting. Three things change from one place to another: who can join the work, what Claude can reach, and where Claude keeps what it learns.

**Who should be able to join?** In a channel, everyone there can see an exchange with Claude and take part in it, which a chat with Claude on your own does not offer. Choose a public channel when anyone on the team should be able to follow along. A private channel fits work that belongs to one specific group, and a DM fits work between you and Claude.

**What does Claude need to reach?** Claude does more than write replies in a thread. It can take action directly in your team's tools and in your own tools, and its reach differs among the three places. A lack of tools does not rule a place out, since Claude can do useful work wherever it has been added, even with no tools connected.

**Where should what Claude learns be kept?** This also depends on the place, so consider it before you begin the work.